**Q: What are the "4 Ds" people bring up with Cowork?**

They are the AI Fluency behaviors: Delegation, Description, Discernment, and Diligence. Taken together, the four describe what fluent use of Claude Cowork looks like. For a rollout team, their practical value is that they give you something to coach toward when you help colleagues get better at using Cowork. Claude Academy links to the framework from its "Set up and govern Cowork" page, under "Explore AI Fluency behaviors," alongside its other resources for training a team.